**Q: My mental model is that every Claude API key belongs to exactly one workspace. So why do some keys in the Admin API response show no workspace ID in their scope?**

That model misses organization-scoped keys. The `scope` field on each API key in the Claude Admin API says where the key can work, and it has two shapes. A key scoped to one workspace names it:

```json
{"type": "workspace", "workspace_id": "wrkspc_..."}
```

A key scoped to the organization carries only the type:

```json
{"type": "organization"}
```

Keys of the second kind can work in several workspaces, and their scope names none of them. Check `type` before reading `workspace_id`, and give organization-scoped keys their own group in any per-workspace inventory.